**Q: A coworker mentioned that Claude drew a chart right in the middle of its answer. What feature is that?**

That is custom visuals, a beta feature available to all Claude users on web and desktop, in both chat and Cowork. Claude can generate diagrams, charts and interactive visuals directly in the conversation. When a visual would explain something better than text, Claude builds one from scratch, shapes it to the specific question you asked, and renders it inline as part of its response. Because each one is made for your question, you get a picture of your own data, process or decision, placed in the reply where you are already reading.